**Routing Claude Desktop model requests through a self-hosted proxy**

An organization that already runs its own proxy for model traffic, whether built in-house or based on LiteLLM or Portkey, can place it between the desktop app and the model provider. In this arrangement, both Claude tab sessions and Code tab sessions deliver their requests to the proxy, and it passes them on to whichever provider serves the Claude models. The deployment that supports this is Claude Desktop on third-party (3P), with a self-hosted LLM gateway acting as the inference provider.